**Why a removed teammate's Claude project may be out of reach**

Remaining members of a Claude Team or Enterprise organization may find that they cannot get to a project a former teammate was working on. This is the expected result when the teammate has been removed from the account and the project had not been shared with the organization or with specific users. The cause is the project's visibility setting: a project set to private cannot be accessed by other members after the removal.